A company's brand materials are often scattered across several enterprise tools. To have Claude search the connected ones and gather its findings into a discovery report, a Claude Cowork user can run a command from Tribe AI's Brand Voice plugin, which is published on GitHub in anthropics/knowledge-work-plugins. Its description reads "Search connected platforms for brand materials and produce a discovery report", and the user types it as:

```
/brand-voice:discover-brand
```